**Q: I have five fixed labels for classifying text with Claude tool use. Don't they have to be listed inside the tool's schema?**

They can go in the prompt instead. In the text classification example of the Claude Cookbook's recipe on extracting structured JSON with tool use (April 3, 2024; Anthropic Python SDK, `claude-haiku-5-5`), the schema of the `print_classification` tool names no categories. It only asks for a `categories` array of items with a `name` and a `score`. The user message supplies the predefined labels:

```python
query = f"""
<document>
{text}
</document>
Use the print_classification tool. The categories can be Politics, Sports, Technology, Entertainment, Business.
"""
```

`text` is the passage to classify. To use your own labels in this pattern, edit the last sentence of the prompt.